# Computer Use and Browser Use Compared

The Claude API offers two toolsets that let a model operate a graphical interface. They differ in how much of the screen they cover and what they can read.

| | Computer use | Browser use |
|---|---|---|
| Toolset | `computer_toolset_20260801` | `browser_toolset_20260801` |
| August 19, 2026 event | Left beta on the Claude API | Launched |
| Working area | A whole desktop | A browser viewport |

**Computer use** in the toolset form needs no beta header on the Claude API. It supports batch actions, meaning several actions in a single turn. Its `zoom` member is on by default, and individual members of the toolset are configured through `configs`. Earlier beta versions, such as `computer_20251124`, are still available. Moving an existing integration to the toolset takes real work, because both the request shape and the tool handling change.

**Browser use** is a client toolset: your application hosts the browser that Claude drives. It keeps screenshot-and-click control and also reads the page itself, including the accessibility tree, elements, forms, and tabs. On top of that it provides element references, form input, tab management, and download reporting. File upload is available only if you opt in.

A task confined to web pages, such as filling in a multi-tab web form, fits browser use, which has access to page structure. A task that reaches into desktop applications outside the browser fits computer use.

The two toolsets became available for the same five models: Claude Fable 5, Claude Mythos 5, Claude Opus 5, Claude Sonnet 5, and Claude Opus 4.8. The Claude API had them on August 19, 2026, and Google Cloud followed on August 20, 2026. A request on Google Cloud carries the same `tools` entries as one sent to the Claude API.